**Q: I mentor local business owners and want to discuss lesson one of Claude Academy's "AI Fluency for small businesses" with my group. What does it ask learners to think about at the end?**

The first lesson includes a reflection made of three questions. Owners consider whether the AI conversation surfaced anything new about their business. They then think about which parts of their operations stand to benefit most from AI collaboration. The third question asks what values or standards should guide how they use AI in their business. These prompts connect to the lesson's goals of articulating values, goals and constraints and of identifying objectives for bringing AI tools into business operations.